A thread in a Claude Managed Agents (beta) multiagent session is the context-isolated event stream in which one agent runs. Threads share the container's filesystem, but they do not share each other's conversation. A subagent can therefore open a file that another agent wrote, yet it has not seen the messages in which that file was mentioned. For this reason, every task that the coordinator delegates must include its input and output file paths, such as the document to read and the JSON file to write.